**One-turn reminders when the `clear_at` beta is not enabled**

An integration that does not use `mid-conversation-system-clear-at-2026-08-21` has no turn-scoped system message in the Claude API, yet it can still remind Claude without editing history. Old reminders must remain untouched: on preserved-thinking models like Claude Fable 5.1, removing one invalidates the `thinking` blocks that follow it. Accumulated copies are workable because Claude Fable 5.1 follows the most recent one. The form to use is a `text` block placed last in the user message that carries the `tool_result` blocks, though not after every tool result on Sonnet 5.5.

```text
turn 1 user: tool_result, text (reminder, kept)
turn 2 user: tool_result, text (reminder, newest)
```